**Q: I already have an Amazon Bedrock API key. Is that the key Claude Platform on AWS takes?**

That key type belongs to Bedrock. Both Bedrock offerings, `bedrock-mantle` and `bedrock-runtime`, authenticate with either AWS IAM (SigV4) or an Amazon Bedrock API key. Claude Platform on AWS, the Anthropic-operated offering billed through AWS Marketplace, authenticates with either AWS IAM (SigV4) or its own kind of key, a Claude Platform on AWS API key.

So the method that all three have in common is AWS IAM with SigV4 request signing. If you prefer key-based authentication, use the key type that matches the product you are calling: a Claude Platform on AWS API key for Claude Platform on AWS, and an Amazon Bedrock API key for Bedrock.